When Claude itself chooses the moment to call a function on an MCP (Model Context Protocol) server and then works directly with whatever that function returns, the function is a tool. Neither a user's click nor the application's code makes the decision; the AI model does. Among the MCP server primitives, this model-controlled behavior is what defines tools.